Future security tools "should give models the capability to investigate and let them find better approaches than we would have prescribed," in the view of an Anthropic security engineer who noted that years had gone into "building systems that encoded how humans investigate." She offered this as the security operations version of the bitter lesson, the AI research observation that general capabilities beat hand-encoded human reasoning. The speaker was Jackie Bow, whose Detection Platform Engineering team at Anthropic built CLUE (Claude Looks Up Evidence).